Contacts are a stated limitation of Claude's integration with iOS apps: Claude does not have direct access to the user's contacts. The Claude iOS app connects to system apps including Messages, Mail, Calendar, Maps, Reminders and Location Services, and it can draft texts and emails that open pre-filled in a messaging or email app. Those drafting features do not come with direct access to the contact list on the device.